**Attaching a Bundle to a Slack workspace**

A Bundle can have a Slack workspace as its target instead of a single Slack channel. In the Anthropic Terraform provider, the workspace is specified with a String identifier carrying the `slws_` prefix. Moving the attachment to another workspace is a replacement rather than an edit: the resource gets destroyed and then re-created, as no in-place update exists for this value. The optional argument that takes the identifier is `slack_workspace_id`, and it belongs to the `anthropic_beta_claude_tag_bundle_target` resource.